Lena, a video editor, keeps a shortcut called `footage` inside her `client-work` folder. It is a symbolic link, a file system pointer to a folder somewhere else. She added both `client-work` and `footage` to a Cowork project, and her next session started with a notice that `footage` was left out.

Cowork doesn't mount a project folder reached through a symbolic link when the link sits inside another of the project's folders and leads outside that folder. The same applies when the link sits inside a folder that a Cowork task on her task list uses and leads outside it. The session starts without the linked folder, and the app tells her.

To fix it, Lena replaces `footage` in the project with the actual folder that the link points to.